**The `scripts/` directory and reusable logic in Agent Skills**

`scripts/` is the directory in an Agent Skill where tested, reusable scripts are bundled. To decide what belongs there, the skill's creator compares the agent's execution traces, the records of the steps it took, across test cases while iterating on the skill. Logic that the agent independently reinvents on each run is the signal. Building charts, parsing a specific format and validating output are typical examples worth writing once as a tested script.